**`A watch is on` after `/background` in Claude Code**

`A watch is on`, `The watch's limits still hold`, and `/ship is still starting` (or the same wording for `/steward`) can appear when you press `←` or type `/background` in Claude Code. They mean that the session stays in the foreground, because Claude Code doesn't move a session to the background during a watch, Claude's ongoing work on a pull request. Take the step that the message names first. One such step is typing `/steward stop`, which ends the watch. After that you can move the session.